A wedding photographer, Anneke, has let five seasons of galleries pile up in a tangle of directories. She wants to reorganize them by year, clear out the empty ones, and find the ones she has lost track of. Since her media sits in Cloudinary, she checks whether its connector for Claude handles folders as well as individual photos. It does: the Cloudinary connector's listing in the Claude marketplace names four folder tools.

```
create-folder
move-folder
delete-folder
search-folders
```

Each maps onto a step of her cleanup: `create-folder` for the new year-based structure, `move-folder` for relocating galleries, `delete-folder` for removing the leftovers, and `search-folders` for tracking down the missing ones.